Non-SPIRE SPIFFE issuers, such as commercial products, follow their own documentation for two tasks when federating with the Claude API: configuring the OIDC discovery endpoint and retrieving JWT-SVIDs, the signed tokens carrying workload identity. They must also populate `iss` and `iat`, which Anthropic requires. From there, Workload Identity Federation is the same as with SPIRE, including the Anthropic-side configuration, acquiring and using the token, and scoping the federation rule.